**`CLAUDE_CODE_MAX_CONTEXT_TOKENS` (Claude Code environment variable)**

`CLAUDE_CODE_MAX_CONTEXT_TOKENS` overrides the context window size that Claude Code assumes for the active model. One use is correcting the window for a gateway or custom model ID. The override doesn't apply the same way in every case, because its effect depends on how Claude Code resolves the model ID. The figure below is only an example value.

```bash
export CLAUDE_CODE_MAX_CONTEXT_TOKENS="200000"
claude
```